Before going on leave, Fatima, who runs a customer support team of people and AI agents, wants to check that responsibilities are clear enough for others to continue without her.

Anthropic's article "Building effective human-agent teams" (June 24, 2026) lists four things that clearly defined roles look like on its own human-agent teams:

1. An agreed-upon task set, in which the team's humans and agents agree on who does what.
2. Humans and agents working in the same shared threads, so anyone can pick up where anyone left off.
3. Humans and agents having access to the right tools for their respective jobs.
4. Descriptions of agents' roles and scopes.

The second item speaks most directly to Fatima's handover: if her work sits in shared threads, a colleague or an agent can continue from the point where she stopped.